An integration test for a ferry-timetable bot asserts that both Claude API responses in a lookup contain reasoning: the one that requests the timetable tool and the one that answers afterward. The test passes on some runs and fails on others.

The assertion is too strict. Within a tool loop, Claude determines again for each request whether thinking is needed. The `thinking` block, which holds Claude's reasoning in a response, can therefore be absent before the tool call, absent after the tool result, or present in both places.

A better test treats the block as optional in each response. If the team wants to record whether Claude thought on a given request, looking for `thinking` blocks in that response confirms it. Any blocks that do appear go back unchanged with the assistant message when the bot returns the tool result.